**Anatomy of a platform decision: Bristol Myers Squibb and Claude Enterprise**

The pharmaceutical company Bristol Myers Squibb (BMS) selected Claude Enterprise as its company-wide AI platform in May 2026. Anthropic's case study "Speeding up new medicine discovery" records the criteria behind that choice and the decisions that accompanied the rollout.

**What criteria decided the platform?** Three are named: agentic capabilities, security posture for regulated environments, and rapid pace of innovation. Greg Meyers, the company's EVP and Chief Digital and Technology Officer, cited the same three when he said that Claude gives BMS "the agentic capabilities, pace of innovation, and security necessary to connect our systems."

**What was the platform for?** In Meyers's view, "most enterprise AI stops at the chatbot." He identified the real prize as the untapped value that remains trapped behind decades of data silos.

**How was company knowledge built in?** BMS used Skills and MCP integrations as the means of codifying its design patterns and technical stack into Claude Code. According to the case study, output consistency improved and developer onboarding accelerated. The company was then exploring whether this model could be extended so that scientists, manufacturing teams and sales representatives would ramp up faster and concentrate on higher-value work.

**How far would the rollout reach?** As Claude Code was adopted, BMS expanded the rollout. Its plan was to bring Claude Cowork to every one of its 30,000+ employees, and the case study lists all 30,000+ as having Claude access.